A disabled MCP server is no longer contacted for a health check when Claude Code 2.1.238 or later reports on it; `claude mcp list` and `claude mcp get` mark it `⊘ Disabled`. Version 2.1.238 also dropped a fullscreen shortcut in which a double press ran `/clear`. Repainting the screen is now the only thing done in fullscreen by the keys involved, Ctrl+L and Cmd+K.